Picture a Workload Identity Federation rule on Claude Platform with both `subject_prefix` and `claims` filled in. A JWT that passes the subject test but fails the claim test is not accepted, since all populated matchers have to succeed together. Leaving every matcher empty is not a way to loosen the rule, because Anthropic rejects such a configuration. Both behaviors belong to the rule's `match` block.